**Competitive teardown and positioning gaps (Claude Academy use case)**

"Competitive teardown and positioning gaps" is a Claude Academy use case in the Product category, built on Claude Cowork and listed at 10 minutes. It walks a product team through having Claude research named competitors and write two deliverables: a feature and positioning matrix, and a gap brief. Together these show where the team's product wins, where it is exposed, and what the competitors have shipped.